**Images, PDFs and large files driving Claude API spend**

When attachments account for much of the bill, the response depends on their type. Pictures should be reduced in size to the level the task actually requires. For PDFs and tabular data, ask whether something must be pulled out or calculated. If so, use the Files API with code execution. If not, bringing in the execution sandbox raises the token count with no benefit.